A software company exposes its engineering docs to Claude. The docs server rejects every tunneled call with status 421, even after the developer put the tunnel's hostname on the server's list of accepted names.

The setup is an MCP tunnel in Claude Enterprise, and the proxy logs `request completed` with status 421. This status means the Model Context Protocol (MCP) server refuses the `Host` header. That header carries the host and port of the route's internal URL, the address the route points to, which explains why the developer's entry didn't help.

The fix is made on the server. The developer reads the host and port from the route's internal URL and adds both to the server's allowed hosts, for example:

```text
docs-mcp.example.corp:8080
```

The proxy passes the server's response back unchanged, so the server's setting is what needs correcting.